**Q: Code review puzzle: two of our Claude API services send the `thinking-binding-controls-2026-08-01` beta header, but only one also sets a `block_binding` object. Are they doing the same thing?**

No. Both touch the preserved-thinking check, in which models such as Claude Fable 5.1 verify that a replayed `thinking` block still matches the `system` prompt, `tools` and messages that came before it.

The service sending the header alone is observing. Enforcement isn't turned on and the model's input stays the same. When a request gets no error, each block that failed the check shows up in the response's `input_transformations` array as a `thinking_mismatch_allowed` entry.

The other service sets `thinking.block_binding.prefix_mismatch_behavior` as well, which opts that individual request into enforcement: `"drop_block"` removes mismatched blocks and `"error"` fails the request.